A new agent on the Claude API benefits from breadth, which a single bash tool supplies. Later, particular needs may appear: confirmation before data is deleted, a modal for questions, auditing of an action, or parallel `grep` calls. Each is the cue to give that action its own tool with typed arguments. Beginning broad and promoting for gating, rendering, auditing or parallelizing is the rule of thumb for tool surface design.